**How do I get the Zoom Contact Center softphone into our CRM with screen-pop and contact lookup?**

Use Smart Embed, which places the Contact Center softphone in the CRM through an iframe. The Zoom plugin, a partner-built plugin in Anthropic's knowledge-work-plugins repository, describes this in its Smart Embed CRM integration scenario. Begin by loading the Smart Embed iframe. Your CRM integration then handles postMessage events: `zcc-init-config-request`, search, resize and engagement events. For contact lookup and screen-pop, it returns contact search results and routes the screen-pop in the CRM. The scenario also says to keep feature flags aligned with the Smart Embed version path.